**Sessions behind our self-hosted Agent Proxy use a Google Cloud service account key for BigQuery. If I give the account only BigQuery Data Viewer, is the data staying put? What else should I set?**

A read-only role such as BigQuery Data Viewer still permits exports, so it doesn't confine the data. To control exports and writes outside your projects, use VPC Service Controls, which limit where data can go.

Tighten the account's grants too. Give access dataset by dataset and bucket by bucket, and allow writes only in the places where sessions have to write. If sessions have no need for jobs or queries, withhold BigQuery Job User and any other role able to create jobs. The self-hosted Agent Proxy is in public beta.